A legal-research product stores links to agent sessions, and its URL router accepts only identifiers that continue with `01` right after `sesn_`. Since moving to the company's own servers, the developer strips an extra word from each ID on the way in and adds it back on the way out.

That workaround can go for new IDs. A self-hosted Claude Managed Agents server inserts a marker after the prefix of every ID it creates, controlled by `server.id_marker` (`CMA_SERVER__ID_MARKER`). The default, `local`, yields `sesn_local_01…`. The value `none` yields `sesn_01…`, matching the hosted service.

```yaml
server:
  id_marker: none
```

On Docker Compose, the lines go in `compose.config.yaml`. Run `docker compose restart cma-server`, then confirm that `docker compose ps cma-server` shows `healthy`, because the restart succeeds even when the server can't start.